**The `contract-review`, `nda-triage` and `compliance` skills**

`contract-review`, `nda-triage` and `compliance` are three of the skills in Anthropic's Legal Productivity Plugin. The `contract-review` skill handles playbook-based contract analysis, meaning analysis against the organization's configured negotiation positions, along with deviation classification and redline generation. The `nda-triage` skill holds the screening criteria for non-disclosure agreements (NDAs), the rules for classifying them and recommendations for routing them. The `compliance` skill deals with privacy regulations (GDPR, CCPA), review of data processing agreements (DPAs) and data subject requests.